**One script, three runs: environment variables in the Anthropic Python SDK**

The script below, saved as `ask.py`, sends one question to the Claude API. It sets no endpoint, no logging and no key; `anthropic.Anthropic()` resolves credentials from the environment, for example from `ANTHROPIC_API_KEY`.

```python
import anthropic

client = anthropic.Anthropic()
response = client.messages.create(
    model="claude-opus-5-6",
    max_tokens=16000,
    messages=[{"role": "user", "content": "What is the capital of France?"}],
)
for block in response.content:
    if block.type == "text":
        print(block.text)
```

The request names a model, sets `max_tokens` and passes `messages`, whose entries are dictionaries made of `role` and `content`. The `if` test in the loop matters. A response holds content blocks of several kinds, among them `TextBlock`, `ThinkingBlock` and `ToolUseBlock`, so reading `.text` on every item would be a mistake.

**Run 1: no extra settings.**

```bash
python ask.py
```

**Run 2: a different server.** Instead of adding `base_url` to the `Anthropic(...)` call, set `ANTHROPIC_BASE_URL`.

```bash
ANTHROPIC_BASE_URL=http://my.test.server.example.com:8083 python ask.py
```

**Run 3: the same server, with SDK logging.** The variable `ANTHROPIC_LOG` switches logging on when its value is `debug` or `info`. The SDK emits its records through `logging`, the module in Python's standard library.

```bash
ANTHROPIC_LOG=debug ANTHROPIC_BASE_URL=http://my.test.server.example.com:8083 python ask.py
```

All three runs execute identical Python code. Only the environment differs, with one variable choosing the server and the other enabling logs.